A company assessing whether the Claude API suits enterprise use may want a trial before it commits. No trial can be switched on by the customer directly, and new accounts include no free credits. For an enterprise evaluation, the step to take is contacting Anthropic sales about a trial, using the page at claude.com/contact-sales.